**`tools.N.custom.name` and `tool_use.name` length errors in Claude Code**

`tools.N.custom.name: String should have at most 128 characters` and `tool_use.name: String should have at most 200 characters` are two Claude Code request errors about tool names that are too long. The field at the start of each message shows which limit was exceeded. For `tools.N.custom.name` the maximum is 128 characters, while for `tool_use.name` it is 200 characters. Both errors can appear in the Claude Code CLI, the Desktop app and cloud sessions, since all three wrap the same CLI.